"I asked for ones and zeros, so why am I getting 128 numbers, some of them negative?" asks a developer on a concert ticketing site, looking at what should be a 1024-dimensional vector for an event description.

The vector is a Voyage AI embedding (Voyage AI by MongoDB is a third party; Anthropic has no embedding model), requested with `output_dtype="binary"`. On models that support it, this setting reduces each dimension to one bit and packs eight bits into each 8-bit integer. The list is therefore 1/8 as long as the real dimension, and 128 integers carry all 1024 bits.

The negative numbers come from the storage type. `binary` returns `int8` values in offset binary: 128 is subtracted from the unsigned byte, so 77 appears as -51. With `output_dtype="ubinary"`, the same byte is returned directly as the `uint8` value 77.